**Working on what an earlier command produced**

Analyzing test failures requires test results to exist already. An example Claude Code slash command for this job therefore begins by reading test output, with the reminder "(Run /test-all first if not done)", where `/test-all` is a separate command that just runs tests. A command that processes the output of previous commands in this way follows what `advanced-workflows.md`, in the command-development skill of Anthropic's plugin-dev plugin, names the pipeline pattern.